A workshop instructor has twenty students each run an agent exercise that creates a session and a cloud environment. She wants a last notebook cell that puts both away once the work is done.

In Claude Managed Agents (beta header `managed-agents-2026-04-01`), cleanup takes three steps in order. Wait for the session to reach idle status, archive the session, and then archive the environment it ran in. With the Python SDK, the wait can poll `sessions.retrieve` against a deadline, and the two `archive` calls take the IDs returned at creation:

```python
import time

BETAS = ["managed-agents-2026-04-01"]
deadline = time.monotonic() + 60
session = client.beta.sessions.retrieve(session.id, betas=BETAS)
while session.status != "idle" and time.monotonic() < deadline:
    time.sleep(1)
    session = client.beta.sessions.retrieve(session.id, betas=BETAS)

if session.status == "idle":
    client.beta.sessions.archive(session.id, betas=BETAS)
    client.beta.environments.archive(env.id, betas=BETAS)
    print("archived")
```

Here `session` and `env` are the objects from `sessions.create` and `environments.create`.